# Code Review: A Claude API Tool Schema in Python

A teammate submitted this schema, the specification that describes a tool to Claude, for the function `get_current_datetime(date_format="%Y-%m-%d %H:%M:%S")`:

```python
schema1 = {
    "name": "get_current_datetime",
    "description": "Gets time",
    "input_schema": {
        "type": "object",
        "properties": {
            "date_format": {"type": "string"}
        },
        "required": ["date_format"]
    }
}
```

**Variable name.** `schema1` says nothing about which function it belongs to. Follow the pattern of function name plus `_schema`, which gives `get_current_datetime_schema` and lets a reader pair the two at a glance.

**Tool description.** Two words are too few. The `description` is crucial for helping Claude understand when to use the function. Aim for 3-4 sentences covering what the tool does, when Claude should use it, and what kind of data comes back.

**Argument description.** `date_format` has a type and nothing more. Each argument deserves its own detailed `description`, and this one should mention Python's strftime format codes.

**Required list.** The Python function already supplies a default for `date_format`. The property can state it with a `"default"` key, and the name can come out of `required`. As this is the only argument, the list ends up empty.

The revised version:

```python
get_current_datetime_schema = {
    "name": "get_current_datetime",
    "description": (
        "Returns the current date and time formatted according to the specified format. "
        "Use it when the current date or time is needed. "
        "The result is a single formatted string."
    ),
    "input_schema": {
        "type": "object",
        "properties": {
            "date_format": {
                "type": "string",
                "description": "A string specifying the format of the returned datetime. Uses Python's strftime format codes.",
                "default": "%Y-%m-%d %H:%M:%S"
            }
        },
        "required": []
    }
}
```